**Listing only RBAC Group settings, or only the organization-wide one**

A Plugin's installation settings can belong to the whole organization or to individual RBAC Groups, and a Claude Enterprise administrator may want only one kind. In the Claude API's Plugins API, List Plugin Installation Settings filters on this through the optional `target_type` query parameter, which takes `rbac_group` for group settings or `organization` for the organization-wide setting.

```bash
curl "https://api.anthropic.com/v1/organizations/plugins/$PLUGIN_ID/installation_settings?target_type=rbac_group" \
    -H 'anthropic-version: 2026-10-21' \
    -H "Authorization: Bearer $ANTHROPIC_API_KEY"
```